**Plan mode and `/init` as starting habits in Claude Code**

Plan mode and `/init` are two habits recommended for new Claude Code users. Plan mode is the permission mode in which Claude proposes changes and you approve before anything is altered; start there for any task that touches multiple files, pressing Shift+Tab until you see "plan". The `/init` command has Claude read your project, and it should be run early because context compounds.

```
/init
```